**Troubleshooting: null or missing product fields in Get Activity Summaries**

This entry applies to `GET /v1/organizations/analytics/summaries` in the Claude API (Claude Enterprise plan, API key with the `read:analytics` scope). A field that is null and a field that is omitted from the JSON have different causes, so check which one you have.

*The `claude_tag_*_active_user_count` keys are not in the response.* The deployment does not offer Claude Tag reporting. In that case the daily, weekly and monthly fields are dropped entirely.

*The Claude Tag keys exist but hold null.* Three causes are possible. The day may have no measured value. Claude Tag data may have been unreadable for this request. Or the request used `filter[]=rbac_group_id:{id}` to scope the series to an RBAC (role-based access control) group; these fields count Slack users, and one who has not linked a Claude account is in no group.

*`science_entitled_user_count` is null.* The response is scoped to an RBAC group. This field counts users holding a Claude Science seat entitlement, and entitlement is org-wide with no per-group analogue. Remove the group filter to request the org-wide series.

*`science_entitled_user_count` is absent.* The per-product breakdown is not enabled for the organization, and the field stays omitted while that is so.

*No Claude in Office numbers can be found.* First check the name, because the product is reported with the `office_agent_` prefix: `office_agent_daily_active_user_count` (requested day), `office_agent_weekly_active_user_count` (7-day rolling window) and `office_agent_monthly_active_user_count` (30-day rolling window). If those keys are missing too, the cause is again that the per-product breakdown is not enabled for the organization.